A ticketing startup's welcome bot tells new hires which Slack channels have Claude available. Its Python code checks `if channel.settings.enabled`, treats an empty value as "no", and leaves some working channels off the list.

The empty value means something else. In the Claude Tag API, the beta through which Claude Enterprise organizations configure Claude Tag (Claude as a teammate in Slack), a channel whose `enabled` setting is `null` has stored no choice of its own. It inherits whether Claude is on. Channels inherit from their workspace, and workspaces inherit from the organization's Slack defaults in claude.ai.

So `"enabled": null` can accompany a channel where Claude is on or one where it is off. The bot should handle `null` as a third case and read what applies in the channel before telling anyone that Claude is unavailable.